Every morning, a plant maintenance supervisor opens an inspection report, copies its text and pastes it into a chat before asking Claude about it. The developer who supports his team wants him to be able to mention the file by name instead.

Model Context Protocol (MCP) resources support exactly that flow. A resource is data that an MCP server exposes under a URI for direct inclusion in prompts. The supervisor types a reference such as "@report.pdf" in his question. The application uses its MCP client to fetch the matching resource from the server, for example at `docs://documents/report.pdf`. It then includes the contents directly in the prompt sent to Claude. If the report says "The report details the state of a 20m condenser tower", Claude has that text in the prompt, with no pasting by the supervisor and no tool call.